**Proxies and libraries as a source of prefix changes**

A proxy or library that you don't own, sitting between your code and the Claude API, is worth checking when thinking blocks fail the prefix check. That check, on models with preserved thinking such as `claude-fable-5-1`, fails a block when the content before it has changed since Claude produced it. To test the intermediary, compare the request it sends onward with the request your code handed to it, and raise any difference with its maintainer.